The Public Company module of Anthropic's Corporate Counsel Plugin (`corporate-legal`) covers public company governance, one of the plugin's four practice areas, but the README's skills table lists no skills for it. A note under that table reads: "Public Company skills coming in next release."